**Q: Isn't Claude Managed Agents simply the successor to the Messages API? My manager wants to know if we should move everything over.**

It is not a successor. Anthropic offers both as ways to build with Claude, and each suits different use cases. The deciding question is who builds the agent loop, meaning the code that keeps prompting the model and running its tools.

With the Messages API, you get direct model prompting access and write that loop yourself, which makes it best for custom loops and fine-grained control. Claude Managed Agents, which is in beta, hands you a pre-built, configurable agent harness running in managed infrastructure, and it is best for long-running tasks and asynchronous work. Code that depends on your own loop logic fits the Messages API.